`disableClaudeAiConnectors` is a Claude Code setting that turns off every claude.ai connector Claude Code fetches itself. These connectors are among the MCP servers Claude Code loads. The setting acts on the whole group, whereas a `deniedMcpServers` entry such as `{ "serverName": "claude.ai Slack" }` blocks only the connector listed under that exact display name, which can change. Connectors in cloud and desktop app sessions have their own controls.